**Memo to a new administrator: alerts for our encryption keys**

Welcome. You now hold the `admin` organization role, so you can set up organization webhooks (beta, Claude API), which let Anthropic notify a URL when our key management service keeps refusing a customer-managed encryption key or when the key works again.

**Creating the endpoint.** You have two routes. In the Claude Console, open platform.claude.com/settings/webhooks and use the Organization tab, which manages endpoints for encryption key events and customer-owned storage events. Copy the signing secret when it appears: the page shows it one time, at creation or when you replace it. The other route is the Admin API, here through the Python SDK:

```python
import anthropic

client = anthropic.Anthropic()

endpoint = client.beta.organization.webhooks.create(
    url="https://example.com/anthropic-webhooks",
    name="Encryption keys",
    enabled_events=[
        "external_key.failed",
        "external_key.recovered",
    ],
)
```

The API returns the endpoint with its `id` and other fields, plus the `signing_secret`.

**Changing it later.** An update that sends a non-empty `enabled_events` list overwrites the endpoint's full set of event types. If you subscribe to something new through the API, repeat the two `external_key` types in the list, or the endpoint stops receiving them.

**Checking the keys directly.** Events can go missing, so we also list our keys and validate each of them. When no event came in for a key and validation reports `success`, you can stop there. The exception is failing Messages API requests, which call for further checks.